**Our team throws away one-off Claude artifacts once the meeting or review is over. Is there anything we should do first?**

Check whether the prompt or the layout is worth keeping. That is the advice Kevin Martin gives in "How the Claude Code team uses Artifacts" (December 16, 2026) for the moment before you let an ephemeral artifact go. An artifact is anything Claude makes for you, such as a document, dashboard or prototype, and an ephemeral one serves a single short-lived purpose and gets no upkeep. Martin writes that several of his team's short-lived artifacts contained parts they kept for later reuse. One engineer saved a design-decisions format as a skill, and a user researcher's topic list and filters moved into the team's permanent research tool.